A solutions architect at a customer-support software vendor is handed a checklist by a colleague: create separate workspaces in the Claude Console, switch one to 30-day retention, and route each customer's requests accordingly. His assignment, though, is to set up Enterprise Frontier Safeguards (EFS), and he wonders whether the checklist gets him there.

It doesn't. Those Console steps, which let a platform offer zero data retention (ZDR) on Covered Models to its eligible customers, apply to Legacy ZDR. They don't apply to EFS. The setup for EFS is described in Anthropic's developer docs, so that is where he should go. The colleague's checklist is the right one only for a platform that is separating eligible customers' traffic under Legacy ZDR.